Vintage-furniture dealers upload photo after photo, plus scanned catalogs, to an appraisal agent. The developer wants to know what happens once a single request to the model gets too heavy, and whether a bigger ceiling is a safe precaution.

On a self-hosted Claude Managed Agents server, `limits.max_model_request_bytes` caps the bytes of messages in one model call. Its default is `67108864` (64 MiB), and its environment variable is `CMA_LIMITS__MAX_MODEL_REQUEST_BYTES`. Over the cap, the server works in order: it drops images and PDFs, and then it summarizes. If the messages remain too large, the session ends, and that ending is permanent.

A higher value is appropriate only for a model gateway that accepts larger calls, so without such a gateway the default should stay. Any value other than the default should be 1 MiB or more.